Because web fetch is a server tool, the Claude API runs it during the request and inserts the results into the conversation; the application neither executes the call nor returns a `tool_result` for it. Timing shifts in one case. If a single group of parallel tool calls contains both web fetch and a client tool (one the application runs), the response comes back with `stop_reason: "tool_use"` before the fetch has happened. The API performs the fetch once the client `tool_result` blocks are sent back.